Can the Claude Go SDK transform a schema that exists only as a map, for instance one read from a file or produced at runtime? It can, on the beta API. For structured outputs, the feature that constrains Claude's reply to a JSON schema, a map-based schema gets SDK transformation by being passed through `BetaJSONSchemaOutputFormat()`.